**If I set a tool to `always_ask` in Claude Managed Agents, will the session sit there until I respond, or does it carry on by itself?**

It waits for you. With `permission_policy: { type: 'always_ask' }`, calls to that tool evaluate to `ask`. The tool-use event arrives with `evaluated_permission === 'ask'`, and the session goes idle until your client sends a `user.tool_confirmation` event with `result: 'allow'` or `result: 'deny'`.

Async tools are the exception. There, only the call itself waits for the decision, and the idle event might never come. For that reason, trigger your approval logic from the tool-use event's `evaluated_permission` value rather than from `session.status_idle`, so that it works in both cases.